**Where did this agent's know-how come from?**

An agent in a Claude Managed Agents (beta) session applies a specialized workflow that no message asked for, and you want to trace its origin. Agents draw on skills (reusable, filesystem-based expertise) automatically when a task makes them relevant, so there are two places to look. One is any GitHub repository mounted on the session, whose root `.claude/skills` directory is scanned at session start. The other is the agent definition itself, specifically its `skills` array.